A lecturer in risk management wants a real case for a seminar question: when software starts watching for AI abuse, does it replace a firm's existing checks or join them? KPMG's position, given by Todd Lohr in an Anthropic interview dated November 23, 2026, is that it joins them. He was speaking of the automated misuse review in Anthropic's Enterprise Frontier Safeguards, which flags signs of serious misuse for KPMG's team. Lohr said KPMG sees it as a natural extension of Trusted AI, the firm's framework for responsible AI use, and an enhancement to its existing risk management processes. He argued that combining automated monitoring, KPMG human oversight, governance controls, and independent assurance creates a stronger and more resilient framework than any one approach alone.